Two alerts fire at a craft brewery within minutes. The batch-planning assistant can't start new conversations, and the one that a brewer opened this morning no longer accepts messages. Nobody deployed any code, but someone did shorten the workspace's list of permitted processing locations.

Both symptoms have one cause in Claude Managed Agents. The agent's `model` object carries `inference_geo`, a pin on the geography that serves its model requests:

```json
{"id": "claude-opus-5-6", "inference_geo": "global"}
```

Once the workspace's `allowed_inference_geos` stopped including `"global"`, new sessions could no longer be created from the agent, and running sessions began refusing further turns. Pins are never grandfathered, because workspaces rely on them for compliance, so the agent's age earns no exemption.

To start work again, save the agent with an allowed pin and create a new session. The morning session's pin can't be edited, since it is fixed for that session's lifetime.